Step 3 of the `/matter-intake` skill in the litigation-legal plugin (anthropics/claude-for-legal) is called Source, and it asks "How did this arrive?" The answer is recorded as one of six values:

```
demand-letter | complaint-served | subpoena | regulator-inquiry | internal-report | pre-suit-threat
```

This step also asks for a seed document, meaning the paper that started the matter. Its prompt to the user reads: "If you have the initiating document (complaint, demand, subpoena), attach or share the path. It sharpens the intake."